**Question: How can I check that my agent is registered in the copilot-kit-ag-ui demo without calling Anthropic?**

Request the info endpoint. In the copilot-kit-ag-ui demo from Anthropic's claude-quickstarts repository, `GET /api/copilotkit/info` returns a list of the registered agents. Reading that list confirms both the agent id and the class registration, and no Anthropic API call is involved. The demo's Claude Code skill `verify` includes it as a probe for a server running on placeholder credentials at port 8799:

```
GET :8799/api/copilotkit/info
```

Since nothing is sent to Anthropic, the check works before you have a real API key or have provisioned any agents.